Before writing a loop that marks a slow call as still running, check that the installed Anthropic SDK knows two things: `status` on `tool_result` (set to `"running"` to leave a call open) and the `wait_20261101` tool type. Both belong to async tools on the Claude Messages API, supported on Claude Opus 4.8 and newer models. Older SDK versions may lack these types, and the latest version includes them. When working in someone else's project, get the user's agreement before upgrading.